# Design note: the life of an action instance in the email-agent demo

In the email-agent demo (TypeScript, anthropics/claude-agent-sdk-demos), an *action instance* is an action template that the agent has filled with precise parameters, shown in chat as a button. The demo's Actions Specification (v2) gives guidance for each stage of an instance's life.

**Creation.** A click executes code directly with parameters pre-filled. The agent should make each instance highly specific and put the full context in its label and description:

```typescript
label: "Send payment reminder to ACME Corp for Invoice #2024-001",
description: "Invoice #2024-001 ($5,000) is 15 days past due",
```

A label such as "Send email" is too generic.

**Execution.** The template's `handler`, an async function, does the work. Where the operation allows it, the handler should be idempotent, so that running it twice has the same effect as running it once. When something goes wrong, the error message should be clear and give the user something to act on.

**Record.** Each run leaves a log entry with eight fields: `timestamp`, `instanceId`, `templateId`, `sessionId`, `params`, `result`, `duration` and `error`. Inside `result` are `success`, `message` and `data`. In an entry for a successfully sent email stamped `2025-01-06T10:30:45.123Z`, `error` is `null`. The action's parameters are written to the log file as well, which for an email means its `to`, `subject` and `body`.

**Cleanup.** The agent creates instances as conversations go on. Old instances should be pruned periodically as resource cleanup.